**Late result: cache effect and two exceptions**

A late result is a `tool_result` block that your application sends for an async call after first answering it with `status: "running"`. On the Claude Messages API it's placed at the end of `messages`, so content already in the prompt cache usually stays unchanged. Two situations are different. Following an empty response or one you left out, it can invalidate the cache from the previous result onward. Directly after a response that ends at a `compaction` block, invalidation can start at that call's latest result before the block.